**Q: We want to give a Slack Connect channel one federated connection in Claude Tag. Can I just attach our existing team bundle? It has a few repos and other connectors in it too.**

Only if the partner company's people may use everything in it. In a channel with guests or in Slack Connect, where Claude can use a federated connection, it can do so for anyone it answers. Those same people can have Claude use the bundle's other connectors and repositories, so attach a bundle that holds only what they may use.

Review the custom instructions as well. Guests and the other company's people can have Claude repeat the instructions it follows in that channel, so include only what they may know.